Producers at a podcast network ask a chat bot whether their Claude role includes a given product feature. The bot searches the role's permission rows for that feature's name, finds nothing, and answers no, although the producers use the feature daily.

The missing case is a blanket grant. In a Claude Enterprise organization, `GET /v1/organizations/rbac_roles/{rbac_role_id}/permissions` (scope `read:members`) can return an `organization` permission whose action is `capability_access_all` (every product feature) or `capability_access_all_ga` (every stable one). The Admin API lists it as one row and does not expand it:

```json
{
  "type": "rbac_role_permission",
  "resource": {
    "type": "organization",
    "organization_id": "12345678-1234-5678-1234-567812345678"
  },
  "action": "capability_access_all_ga"
}
```

The bot should look for these two actions first and count such a row as covering everything its variant describes. It must not stretch the row to model access, the `permission_`-prefixed admin-panel permissions, or `inference_hooks_inspection`, because a blanket grant covers none of those.